The full integration suite for Olumide's embedded firmware takes about twenty-five minutes. He asked Claude Code to rebuild and run it while the experimental scripted-tool-calls option was on. He sat waiting, and the run ended well before the suite could finish.

He hit the long-running code limit of Code Mode, the experimental Claude Code feature in which Claude writes JavaScript that makes several tool calls in one step. Unless code can run in the background, the user waits for a piece of code to finish, and the code stops after ten minutes. A twenty-five-minute suite doesn't fit in that window. When background running isn't available to his session, Olumide should give Code Mode work that completes within ten minutes, such as one subset of the tests. Code Mode is off by default, so a session started without `CLAUDE_CODE_EXPERIMENTAL_CODE_MODE` uses the ordinary tools.